**Computing cost per request without hitting nulls**

Dividing spend by request count fails on a Claude cost report that is split by cost type or token type, because no row in such a response has a count. In the beta Usage and Cost Analytics API, specifying `group_by[]=cost_type` or `group_by[]=token_type` on `GET /v1/organizations/analytics/cost` sets the `cost` object's `requests` field to `null` throughout. A per-request calculation therefore has to leave both of those dimensions out of its cost query.